`inference.gateway.streaming` belongs to the `gateway` provider of self-hosted Claude Managed Agents and controls the one exception to streamed model replies. Replies don't stream when the server uses `gateway` and this setting is off. In every other configuration, they stream. A server on another provider therefore has to switch to `gateway` before streaming can be turned off. For the `bedrock-invoke` and `vertex-raw-predict` formats, the setting already defaults to off.